**Moved classes and shorter names in the Java SDK**

Imports and class names written against Anthropic's Java library before March 13, 2025 may not match later versions. On that date the client's classes were relocated into subpackages and given shorter names, a change marked as breaking. It shipped as version 0.8.0 of the Anthropic Java SDK (anthropic-sdk-java), between 0.7.0 and 0.9.0.